Priya, a platform engineer at a logistics firm, wants to run her company's Claude Code sign-in and model proxy on a Kubernetes cluster she already has. The cluster sits on its own network, and she plans to peer it with the network that holds the Postgres database.

That plan fails for Claude apps gateway on Google Kubernetes Engine (GKE). In the Google Cloud example deployment, the gateway's store is a Cloud SQL for PostgreSQL instance with a private IP only. Cloud SQL private IP is itself a peered network, and peering is non-transitive, so VPC peering alone doesn't let pods reach the database. The cluster must be on the same VPC as the Cloud SQL instance.

Priya creates a new cluster on that VPC by passing these flags to `gcloud container clusters create`:

```bash
--network="$VPC" --subnetwork=cc-gateway-subnet
```

Here `$VPC` is the network created for Cloud SQL.